**What does `tool_addition` require, and is it always cache-safe?**

*Planning to use it on the Claude API so our cached tool list stays untouched.*

It isn't always cache-safe: under some conditions a `tool_addition` still causes a prompt cache miss, so check the rules for defining tools in a message. The block goes inside a mid-conversation system message (a `{"role": "system"}` message appended to the conversation) and can either add a new tool or change an existing tool's definition while the original tools stay as sent.

Three requirements apply: a model that supports mid-conversation system messages (Claude Sonnet 5 does not), the `inline-tools-2026-09-15` beta header, and a platform that accepts that header. By comparison, modifying the original tool definitions invalidates the entire cache.